**Running a script automatically when something happens in Claude Code**

Linting after each edit, posting to Slack, stopping edits to protected paths and getting a desktop ping when Claude needs input share one pattern: a shell script runs in response to an event. Claude Code has such events before a tool runs, after a file is edited and when it is waiting on the user. Scripts attached to them are called hooks, and the desktop ping, a frequent starting point, is a Notification hook.